**Choosing the tab for a screenshot or network read**

When a screenshot or a network read in the Claude Messages API's browser toolset names no tab, it goes to the active tab. An empty input object is therefore valid for both the `screenshot` tool and the `read_network` tool:

```json
{}
```

Pointing either tool at a particular tab takes one field, and neither tool defines any other input. That field is `tab_id`, an optional value that may be a string or null.